Linked billing, the beta feature that lets customers pay for a product's Claude API usage themselves, fits products whose users are mostly Claude Platform customers with their own Claude organization. It also places a requirement on the developer. To offer it, the developer's own organization must pay Anthropic directly, and the two ways to do so are prepaid credits and invoiced billing.